**A custom tool with no policy in a Managed Agents response**

A custom tool returned by the beta Claude API call `POST /v1/agents` (`anthropic-beta: managed-agents-2026-04-01`) may show only its type, name, description and input schema, as in this illustrative entry:

```json
{
  "type": "custom",
  "name": "get_status",
  "description": "Return the current status.",
  "input_schema": { "type": "object" }
}
```

Such a tool is governed by `always_allow`, because that is what an unset policy means for Managed Agents custom tools. Code reading the agent object should handle the missing key and interpret it that way. The omitted optional field is `permission_policy`.